**Is the URL for listing session resources the same on AWS?**

*We use Claude Platform on AWS. I assumed I'd keep api.anthropic.com and only swap credentials.*

The host changes too. On Claude Platform on AWS, the beta List Session Resources call for Managed Agents goes to a URL that contains your AWS region:

```
https://aws-external-anthropic.$AWS_REGION.api.aws/v1/sessions/$SESSION_ID/resources
```

The path after the host, `/v1/sessions/$SESSION_ID/resources`, stays as it is on the Claude API. The documented AWS example sends these Anthropic headers:

```
anthropic-version: 2026-10-21
anthropic-beta: managed-agents-2026-04-01
anthropic-workspace-id: $ANTHROPIC_AWS_WORKSPACE_ID
```

Of the three, the workspace header is the one that the api.anthropic.com example doesn't include. The AWS example also authenticates differently, with AWS SigV4 signing.